**Everything we have lives on AWS, and we just got verified for Mythos. I take it both recent versions are on Claude Platform on AWS?**

Don't count on either. Claude Mythos 5.1 is not offered on Claude Platform on AWS, and the docs don't list Claude Mythos 5.2 for it.

Claude Mythos 5.2 (`claude-mythos-5-2`) is available in two confirmed places: the Claude API and Claude Models on Google Cloud (Anthropic managed). For any other platform, confirm availability on the model's docs page before you plan a deployment. Access remains limited to organizations verified through Anthropic's verification programs, such as the Cyber Verification Program. Claude Mythos 5.2 is the same model as Claude Fable 5.2, with matching capabilities, limits and per-token pricing.